A freelance developer spends her working day in Claude Code and would like to check a project for vulnerabilities without switching tools. She would also rather her code stay where it already is.

Anthropic offers the Claude Security plugin for Claude Code for this. The plugin lets her scan, validate, and patch directly inside Claude Code, and it keeps all code inside her own environment. Scanning looks for vulnerabilities, validating checks the findings, and patching fixes them.

She is eligible to use it, since the plugin is available for all Claude Code users, though it is in beta. It works only with the models available in her Claude Code account. Scans powered by Claude Mythos 5.1 are a feature of the Claude Security app on Claude.ai and are not available through the plugin.